# Worked example: answering four feature requests in a HIPAA-ready organization

An administrator of a HIPAA-ready Claude Enterprise organization has four requests from staff. The organization has accepted Anthropic's Business Associate Agreement (BAA). Its Primary Owner is still deciding whether to apply the HIPAA configuration, the setting that brings Claude Code (local mode) and Cowork (local mode) under that BAA.

*Request one: Cowork in Claude Desktop.* As things stand it is available to use and not covered. It becomes covered as an Eligible Service when the configuration is applied to both local mode products, under versions of the BAA accepted after 12/2/25, so the administrator also confirms when the organization accepted its agreement.

*Request two: Cowork in the cloud and Dispatch.* Both can be used for now, outside BAA coverage. The administrator points out the trade-off to the Primary Owner: applying the configuration makes both unavailable.

*Request three: Claude for Microsoft 365.* It is available to use, but some of its features are in beta and the BAA doesn't cover them. An administrator who enables it is responsible for ensuring that the workforce uses it in compliance with applicable legal obligations.

*Request four: Claude Slides.* The answer is not yet. Claude Slides, like the other beta features Claude Design and Claude Docs, isn't available yet for HIPAA-ready organizations.

To back the replies with contract terms, the administrator opens the Implementation Guide for HIPAA Entities on the Anthropic Trust Center, which holds the contractual list of Eligible Services.